**Minimum versions of Claude Code and Claude Desktop for the HIPAA configuration?**

Claude Code must be v2.1.285 or later, and Claude Desktop must be v2.19675.0 or later. An organization whose people work in both the terminal and the Claude Desktop app has to update both of them.

Don't treat those numbers as permanent, because Anthropic raises the minimum version over time. The requirement applies to organizations that have the HIPAA configuration, which is an organization setting on Claude Enterprise plans for organizations that handle protected health information (PHI) and have a Business Associate Agreement (BAA) with Anthropic. Anthropic recommends finishing the updates before the configuration is applied.